# Glossary: five terms for Claude API responses that call several tools

**Parallel tool use.** The Claude API behavior in which Claude may request more than one tool in a single response. It is on by default for supported models such as `claude-opus-5-6`, and an application can disable it when needed.

**`tool_use` block.** A content block in Claude's assistant turn that represents one tool call. A response that calls tools has a `stop_reason` of `tool_use`, and the turn can contain several of these blocks.

**`tool_use_id`.** The field in a `tool_result` block that says which call the result answers. Its value is the `id` of the matching `tool_use` block. In Python, where `tool_use` is the block from the response and `result` is the tool's output:

```python
{"type": "tool_result", "tool_use_id": tool_use.id, "content": result}
```

**Batch action.** A turn in which Claude returns several member tool calls of the computer use tool or the browser use tool. These two tools have stricter rules than other tools, whose execution order the developer chooses. The application runs the calls sequentially in their order of appearance and stops at the first failure. Every call left unexecuted is answered with the exact text that the tool defines.

**Async tool.** An optional feature for custom tools that are slow. In the user message that follows the call, the `tool_result` block can have `status: "running"`. The application then sends the tool's output in later messages.